**What cma-dispatcher needs in order to suspend a sandbox**

Suspending a Sandbox and later bringing it back means changing its spec: `spec.replicas` moves between `0` and `1` on `v1alpha1`, and `spec.operatingMode` moves between `Suspended` and `Running` on `v1beta1`. Anthropic's `cma-dispatcher`, which runs CMA sessions in pods through Kubernetes Agent Sandbox, makes these changes in either `-claim-mode`. The RBAC grant that allows them is the `patch` verb on `sandboxes`.